An omitted `.thinking(...)` call changed meaning with Claude Opus 5. In the Claude API Java SDK, a `MessageCreateParams` built without that call got no thinking from Claude Opus 4.7 or Claude Opus 4.8. On Claude Opus 5, where thinking is on by default, the identical request runs adaptive thinking, in which the model decides when and how much to think. Adding the explicit form below is equivalent on Claude Opus 5:

```java
.thinking(ThinkingConfigAdaptive.builder().build())
```